**Two ways a mismatch can end**

Either the request fails outright, or the thinking that came after the altered spot is gone. These are the possible consequences when a Claude API client truncates or otherwise rewrites earlier turns and then replays `thinking` blocks to a model such as Claude Mythos 5.2 or Opus 5.5. The check being failed is preserved thinking, which requires the conversation to match each block's `signature`. The failing request goes by the name `error`, and the lost reasoning by the name `drop_block`.